**Q: So I've got a user's ID, and I'd like to look up just that one person's membership through the Claude API without pulling a whole list. Is the user ID all I need for that?**

No, the path also needs the workspace ID. In the Claude API's beta organization endpoints, Get Workspace Member identifies the member by both values:

```
GET /v1/organizations/workspaces/{workspace_id}/members/{user_id}
```

Here `{workspace_id}` names the workspace and `{user_id}` names the user within it. The workspace ID comes first, after `/workspaces/`, and the user ID comes last, after `/members/`. Leaving off the final segment turns the GET request into List Workspace Members. Update Workspace Member and Delete Workspace Member use the same two-ID path with other methods.